**Q: New admin here. How do I get twelve new hires into our Claude Team workspace without adding them one at a time?**

Use "Bulk add." It accepts email addresses that you type or paste, separated by commas or new lines, and invites everyone together.

The standard invitation flow, open to Admins and above on Claude Team and Enterprise plans, works like this:

1. Open Organization settings > Members and click "Add member."
2. Enter the email address.
3. Pick a seat type.
4. Set the person's role and permissions.
5. Click "Add members," which sends the email invitation.

Check the addresses first: each one must use one of your organization's allowed email domains.